**I turned off `bash` for my agent. Is the local copy of its `read_only` memory store now safe from changes in my self-hosted Claude Managed Agents sandbox?**

You've done one of two steps. Disabling the `bash` tool closes the shell route, but custom tools and MCP servers that you serve from the sandbox run with the worker's permissions and can still modify the working copy under `/mnt/memory/`. To finish, make sure the agent has no custom tool or MCP server that writes to the sandbox's filesystem. With both measures in place, local changes are prevented too. The `read_only` setting already covers the rest: `write` and `edit` refuse the store's directory, and nothing in it gets uploaded. This applies to the self-hosted sandboxes beta.